When a Data Processing Agreement contemplates sending data across borders, the reviewer needs to know which transfer mechanism requirements are operative right now for each route, or corridor, from origin to destination. Researching those current requirements, corridor by corridor, is a task that Anthropic's claude-for-legal repository assigns to Claude. The instruction is triggered only when the agreement contemplates cross-border transfers, and it appears in the privacy-legal plugin's skill named `dpa-review`.